`fetchUI` is the call that the Zoom plugin's Contact Center iOS patterns use to show a service's interface. It takes a closure that receives `vc`, an optional view controller. The closure unwraps it with `if let vc` and pushes it onto the navigation controller with animation. Chat, video and scheduled callback services all follow this shape; the chat version is:

```swift
chat.fetchUI { vc in
    if let vc { self.navigationController?.pushViewController(vc, animated: true) }
}
```